To cut off `$.http.fetch` requests from all the Claude Code mods that users install, an administrator has two routes. One is to write a policy mod (an organization's own mod that watches or refuses what other mods do) with a hook on `http.fetch` that turns down users' mods. A hook that fails is skipped and the request proceeds, so the hook must have a `.catch` handler that also refuses. The other route stops those code-running plugins from loading at all, through this option in managed settings:

```json
{
  "pluginConfigs": {
    "cc-plugin-sec-default@builtin": {
      "options": {
        "allowManagedModsOnly": true
      }
    }
  }
}
```